Members of a Claude Enterprise organization who are in none of the RBAC Groups listed in `rbac_group_order` can end up with no Claude Code managed settings after a mode change. This happens when a group already had settings written through the beta Claude Code Managed Settings API and nobody set the default settings first, since in that case the organization settings are not copied into the defaults. Setting the default settings beforehand prevents the gap. The mode change in question is the move from `organization` mode to `rbac_groups` mode.